A document made with a licensed font does not have to carry the font's license, but the font files themselves do. Changed or unchanged, partial or complete, they must be distributed entirely under the same license and must not go out under any other. That rule, with its exception for documents, is Condition 5 of the SIL Open Font License Version 1.1, which Anthropic reproduces in the third-party notices of anthropics/skills.